On Linux, the order of steps is to update Claude Desktop first and edit the managed file second. While a fleet moves to version 4.16336.0, a device that hasn't yet updated doesn't recognize the key that limits it to one mode, either third-party inference or standard Claude Desktop. For that reason `deploymentMode` should go into `/etc/claude-desktop/managed-settings.json` device by device, once each one runs 4.16336.0 or later.